Two values can record that a customer qualifies for zero data retention (ZDR). A match against Anthropic's eligibility list is written as `{"type": "list", "eligibility_list_id": "elst_..."}`, with the matched version's ID. Meeting criteria that Anthropic approved in writing is written as `{"type": "policy"}`. Either value goes under the `efs_edc_20261119` key of `policy_attestations`, leaving that object's other keys unchanged. The Claude API call that sets it is `POST /v1/user_profiles/{id}`, sent with the `platform-efs-attestation-2026-11-05` beta.